**Q: Can I add Subtotal: For Brands to Claude and try it out without having a Subtotal plan?**

No. Subtotal: For Brands requires a Subtotal account, and that account must have an active plan. To set the plugin up, you sign in with your Subtotal dashboard credentials and then choose which team to connect. The choice of team matters, because the plugin's listing in the Claude marketplace says every answer is scoped to your own team's data and access settings. Once connected, you can ask about the verified retail purchases that customers share with your brand.